Long before trying Claude Code, Tunde set up his own linked checkout with `git worktree add` for a release branch. He started a background session from inside that directory, the job finished, and now he hesitates to delete it in case his checkout disappears too.

His checkout is safe. When a user made the worktree personally and launched the background session from within it, deleting the session leaves the worktree on disk. That holds for both methods: `Ctrl+X` twice in agent view (opened with `claude agents`, currently in research preview) and `claude rm <id>` in the shell. Keeping or removing the directory is Tunde's decision.

The rule differs for a worktree that Claude created for a session. Agent view removes that kind on deletion, along with its uncommitted changes.